**Other Comorbidities and Concurrent Medications exclusions (clinical-trial-protocol skill)**

The clinical-trial-protocol skill in Anthropic's anthropics/healthcare repository has an Other Comorbidities exclusion category for coexisting illnesses. It covers severe pulmonary disease, active neurological disease such as seizures or recent stroke, psychiatric conditions that impair compliance or consent, active autoimmune disease requiring treatment, and bleeding disorders or coagulopathy. A separate Concurrent Medications category covers a list of prohibited medications, chronic immunosuppressants with stated exceptions, and enrollment in another trial at the same time.